On Claude Opus 5.6 and Claude Sonnet 5.6, a thinking summary (a summary of the model's reasoning) comes only once that reasoning has ended. Anthropic flagged this timing on December 21, 2026, when it launched both models. The consequence falls on apps that show thinking summaries live: with `claude-opus-5-6` or `claude-sonnet-5-6`, the summary can't signal progress while the model is still reasoning, so these apps need to add another progress indicator.